A freelance journalist keeps every interview note and half-formed pitch in one note-taking app on her Mac. She wants her AI assistant to reach those notes directly, because copying text back and forth between windows is slowing her down.

The app she uses is Drafts, and the Claude marketplace's plugins section has a listing for it, also named Drafts. The listing describes a Model Context Protocol (MCP) server, a program that gives an AI assistant a set of named tools to call. This server enables AI assistants to interact with the Drafts app on macOS, and it does so through AppleScript.

The listing names macOS as the platform, which matches her setup. She can open claude.com/marketplace/plugins/drafts and select "Add to Claude."